A comics publisher has settled on Claude Sonnet 5 for drafting speech-bubble translations, and the engineering lead keeps the team on that model with a note in the README. She would prefer that AWS enforce the choice for developers who sign in through the company's identity provider.

With Claude in Amazon Bedrock, an IAM assumed role does this through its permissions policy. The action to grant is:

```
bedrock-mantle:CreateInference
```

The administrator grants that action only on the ARNs (AWS resource identifiers) of the allowed models, here the ARN for Claude Sonnet 5, which scopes the role to that model. The role's other policy, the trust policy, has a separate job: it names the identity provider, which may be SAML, OIDC or AWS Identity Center. Developers who assume the role receive temporary credentials from AWS STS, with a 12-hour maximum session.